Before an absolute cost from a Claude eval goes into a report, one question needs an answer: how were cache reads and writes priced? Exact token counts from the cache breakpoints are what the Claude API bills on, and the tool that ran the eval may have used another method. In one measured migration, a reduction of 43% against the old-model baseline became about 40% once both arms were re-priced the API's way. The record to inspect is the eval harness's cost ledger.